Someone looking for the published images and chart for Claude Managed Agents self-hosted sandboxes on Kubernetes should know that they were published to Google Artifact Registry. The Helm chart went there on 2026-11-06, together with the dispatcher, sandbox and sandbox source images. That publication was part of version 0.1.0 of the sandboxes component, which lives in the anthropics/anthropic-cli repository.